**Q: How does the statistical-analysis skill in Anthropic's Data Analyst plugin measure how scattered the values are? I only know standard deviation.**

Standard deviation is one of four measures of spread in the statistical-analysis skill. It tells you how far values typically fall from the mean, and the skill uses it with normally distributed data.

For skewed data the skill uses the interquartile range (IQR), the distance from p25 to p75, the 25th and 75th percentiles. The IQR is robust to outliers. To compare variability across metrics with different scales, it uses the coefficient of variation (CV), calculated as StdDev / Mean. The fourth measure is the range, max minus min, which is sensitive to outliers but gives a quick sense of the data's extent.